A Google Cloud service account's JSON key file is supplied to a Claude Tag Bundle as text: its contents go in one string, the secret `key` field. The OAuth scopes, one or several with spaces between them, go in `scope`. Neither field can be left out of a `gcp_service_account_key` credential added through the beta Claude Tag API for Claude Enterprise organizations.